**Q: I saw a Bigdata.com plugin in the Claude plugin marketplace. Is that the official one, and what does it actually do?**

Yes, the listing for Bigdata.com in the Claude plugin marketplace on claude.com describes it as the official Bigdata.com plugin. Its purpose is financial work: according to the listing, it provides tools for financial research, analytics, and intelligence. Those tools are powered by Bigdata MCP. The listing's own one-line description reads: "Official Bigdata.com plugin providing financial research, analytics, and intelligence tools powered by Bigdata MCP."